**`Ctrl+X` on a session row**

`Ctrl+X` stops the selected session in Claude Code's agent view (`claude agents`, research preview). A second `Ctrl+X` within two seconds deletes it from the list, and `Esc` dismisses the confirmation without deleting. The second press deletes the session even when the stop attempt fails, for example because the background service isn't responding. In that case the confirmation stays active for another two seconds, and the delete ends the session's process itself.